A community forum uses Claude to draft short summaries of reported posts for moderators. The code assumes every call ends with a usable summary and writes the result straight to the moderation queue. Before switching from Claude Haiku 4.5 to Claude Haiku 5.5, the developer asks what happens when the model won't process a post.

Claude Haiku 5.5 runs safety classifiers that can decline a request. The Messages API reports this in `stop_reason`, the response field that says why generation ended:

```json
{ "stop_reason": "refusal" }
```

There is no server-side fallback for Claude Haiku 5.5, so handling a declined request falls to the client code. The developer adds a check for `stop_reason: "refusal"` before anything is written to the queue. In that branch, the forum marks the post as unsummarized and shows the moderator the original text.